`Anthropic::BaseModel` is the class that structured output models inherit from in the Anthropic Ruby SDK. A structured output model describes the JSON shape that Claude's response should take. Inside the subclass, each field is declared with `required` or `optional`, followed by the field name as a symbol and its type, as in `required :value, Float`.

```ruby
class FamousNumber < Anthropic::BaseModel
  required :value, Float
end
```